`metadata.pluginRoot` is a value that a plugin marketplace can set, and Claude Desktop v19.9903.0 (2026-12-10) tightened its handling in third-party (3P) deployments. A plugin stored there loads only if its `source` starts with `./` and gives the full path from the marketplace's root. Entries written another way had to be corrected before computers updated.